**Worked example: tracing three Python chunking functions**

The Claude Academy course "Claude with Amazon Bedrock" provides three functions that split text into chunks for RAG (Retrieval Augmented Generation).

**By character**

```python
def chunk_by_char(text, chunk_size=150, chunk_overlap=20):
    chunks = []
    start_idx = 0
    while start_idx < len(text):
        end_idx = min(start_idx + chunk_size, len(text))
        chunk_text = text[start_idx:end_idx]
        chunks.append(chunk_text)
        start_idx = (
            end_idx - chunk_overlap if end_idx < len(text) else len(text)
        )
    return chunks
```

Take a 325-character text with the defaults. The first slice is `text[0:150]`, and the start moves back 20 to 130. The second is `text[130:280]`, giving a new start of 260. The third is `text[260:325]`, which reaches the end and finishes the loop. The chunks hold 150, 150 and 65 characters.

**By sentence**

```python
import re

def chunk_by_sentence(text, max_sentences_per_chunk=5, overlap_sentences=1):
    sentences = re.split(r"(?<=[.!?])\s+", text)
    chunks = []
    start_idx = 0
    while start_idx < len(sentences):
        end_idx = min(start_idx + max_sentences_per_chunk, len(sentences))
        current_chunk = sentences[start_idx:end_idx]
        chunks.append(" ".join(current_chunk))
        start_idx += max_sentences_per_chunk - overlap_sentences
        if start_idx < 0:
            start_idx = 0
    return chunks
```

Suppose the split yields 12 sentences. Each pass advances by 5 − 1 = 4, so `start_idx` takes the values 0, 4 and 8. The chunks contain sentences 1 to 5, 5 to 9, and 9 to 12.

**By section**

```python
def chunk_by_section(document_text):
    pattern = r"\n## "
    return re.split(pattern, document_text)
```

For a markdown document with an opening line followed by two `##` sections, one on medical research and one on software engineering, the pattern matches twice. The result is three chunks: the opening line and one chunk per section.